# Briefing: Organization Users in the Claude API's Compliance API

The Compliance API, part of the Claude API, has a reference page titled "Users" among its organization pages, published at https://platform.claude.com/docs/en/api/compliance/organizations/users. That page documents an operation for listing an organization's users and an object that carries information about those users.

**The operation.** Its name is "List organization users", and its documented purpose is to "List current user members of an organization." It is called with the HTTP method GET:

```
GET /v1/compliance/organizations/{org_uuid}/users
```

The segment in braces, `org_uuid`, is a path parameter, meaning a value placed inside the URL path itself. It identifies the organization whose members are listed. The word "current" sets the scope of the result: the listing covers the users who are members of that organization at present.

**The object.** Under the heading "User List Response", the same page defines `UserListResponse`, which is typed as an object. Its description reads "User member information for compliance responses." A developer who wants to know how the Compliance API represents an organization's user members looks for this name.

The two descriptions share the phrase "user member". The endpoint lists the user members of one organization, and `UserListResponse` is the object that holds information about user members in compliance responses.